"We never told it to reason step by step, so it doesn't," says an engineer at a fitness-tracker company about a coding agent on Claude Managed Agents. The agent's configuration leaves both the thinking option and effort unset, and the team wants to compare it with Anthropic's results.

Leaving the option out did not switch thinking off in Anthropic's 134-task coding benchmark on Claude Managed Agents, run October 21 to 23, 2026, with Claude Opus 5.5 and Claude Haiku 5.5. The evaluation set no thinking option, so thinking ran at its default: on, with the model choosing when to think.

Effort, the setting that trades intelligence for cost within one model, also has a default. For Claude Opus 5.5 it is `medium`. The team's agent, if it is Claude Opus 5.5 working alone, therefore lines up with the benchmark's `medium` configuration, not the `low` one.